An organization on Claude Platform on AWS has a policy for new workspaces, and IAM controls who may read it and who may edit it. When you prepare your own IAM policy for Enterprise Frontier Safeguards setup (beta), both abilities belong in it, each allowed on `Resource: "*"`. Among the `aws-external-anthropic` actions, reading is granted by `GetAccountWorkspacePolicy`, and editing is granted by `UpdateAccountWorkspacePolicy`.